**Let the generator finish before the request starts**

Output that a program is still producing may reach the `ant` CLI too late, because `ant` waits at most 10 ms for stdin. Run the program to completion, keep the result in a variable, and only then call the Claude API. Joining the steps with `&&` means a failed program leads to no `ant` call. The variable goes in through a here-string (bash and zsh): `body=$(python3 gen.py) && ant ... <<<"$body"`. Choose differently if a secret sits in a required field. The here-string form can leave the body in a temp file, so the last step becomes `printf '%s' "$body" | ant ...`.